Claude built a travel itinerary as an HTML file for Rosa, a tour organizer. In the file's preview she clicks a hotel link and it opens at once, but a booking link with an enormous address brings up a question first.

When you click a link to a website in the preview of an HTML file that Claude wrote, Claude Desktop opens the website in your browser. For some links, it shows the full address and asks first, for example when the address is very long or leads to a Claude page. Rosa selects **Open link** to open the website, or **Cancel** to stay in the file.

This concerns links you click yourself, not pages Claude fetches in a Cowork task. It describes the latest Claude Desktop version and also applies when an organization deploys Claude Desktop with its own model provider.